**Q: What are my options for choosing which `ant` profile a command runs under, and which of them stick?**

One option persists and two last for a single command. `ant profile activate <name>` changes the default profile of the Claude API's `ant` CLI for later commands. The `--profile` flag and an inline `ANTHROPIC_PROFILE` variable each apply to one invocation. `ant profile list` shows the profiles you have.

```sh
ant profile list                            # inspect
ant profile activate <name>                 # new default
ant --profile <name> models list            # once
ANTHROPIC_PROFILE=<name> ant models list    # once
```

Watch for an exported `ANTHROPIC_API_KEY` or `ANTHROPIC_AUTH_TOKEN`, which overrides the profile you chose. From `ant` 2.17.0, a profile passed with `--profile` is the exception and isn't overridden.